**Tool use system prompt: what it says about parameter values**

The tool use system prompt, which the Claude API builds when a request has the `tools` parameter, includes this passage on how parameters are written:

```text
String and scalar parameters should be specified as is, while lists and objects should use JSON format. Note that spaces for string values are not stripped. The output is not expected to be valid XML and is parsed with regular expressions.
```

JSON format thus applies to lists and objects, whereas strings and scalars are given plainly and strings keep their spaces.